Advisor-side prompt caching stores the advisor model's own transcript so later advisor calls in the same conversation can reuse it. It belongs to the Claude API's advisor tool (beta header `advisor-tool-2026-03-01`), which lets an executor model consult a stronger model. You switch it on with a `caching` object on the tool definition, shown here in Python:

```python
tools = [
    {
        "type": "advisor_20260301",
        "name": "advisor",
        "model": "claude-opus-5-6",
        "caching": {"type": "ephemeral", "ttl": "5m"},
    }
]
```